Ingrid manages software purchasing for an engineering consultancy. A team lead has asked to run Claude Code sessions on the firm's own hardware, and she must confirm whether the firm's account qualifies and whether the feature is already switched on.

The request concerns self-hosted environments, which run Claude Code sessions inside an organization's network instead of on Anthropic's infrastructure. As announced on Aug 6, 2026, three conditions applied. The feature was in public beta on Team and Enterprise plans. It was off by default. It was also not available at that time to organizations using zero data retention. Ingrid therefore checks that the firm is on Team or Enterprise and whether it uses zero data retention. If the account qualifies, setup is done by opening Manage self-hosted environments in admin settings.